**What comes before structuring a prompt with XML tags**

Practices such as structuring a prompt with XML tags belong to prompt engineering, the work of improving a prompt you have written. The Claude Academy course "Claude with Amazon Bedrock" presents these practices as following from an earlier activity, in which prompts are tested automatically. That automated testing of prompts is called prompt evaluation.